Whenever Nadia's company adds a model to its LLM gateway, she updates a wiki page of model names for developers to copy into Claude Code.

Gateway model discovery can do this job. When `ANTHROPIC_BASE_URL` points at a gateway that exposes the Anthropic Messages format, Claude Code can query the gateway's `/v1/models` endpoint at startup and add the returned models to the `/model` picker. Discovery is off by default, and `CLAUDE_CODE_ENABLE_GATEWAY_MODEL_DISCOVERY=1` turns it on. It doesn't run if any `CLAUDE_CODE_USE_*` provider variable is set, or if `ANTHROPIC_BASE_URL` is unset or points at `api.anthropic.com`.

One setting can hide the results. If a developer or an administrator set `replaceBuiltInOptions` in a `modelPicker` lineup, Claude Code keeps the discovered models out of the picker. Nadia checks for that setting if the list looks unchanged.